**Confirming that Anthropic received a Safety Case response**

*Q: We're scripting our review workflow for Enterprise Frontier Safeguards, and I'd love a definite "got it" signal before marking our ticket done. Which field gives me that?*

Use `status.reason.type` in the Safety Case file. Enterprise Frontier Safeguards is in beta, and it stores each Safety Case, Anthropic's request to investigate a set of messages, as JSON under `review-cases/` in your Case bucket. When `status.type` is `closed` and `status.reason.type` is `responded`, Anthropic has received your team's response.

Have the script test `status.reason` for `null` before reading its `type`. A `null` reason is possible even when Anthropic holds your response. On Claude Platform, the Safety Cases API always returns a reason, so the script can fall back to it.